"What If the Theorist Built This" is a plugin listed in the Claude plugin marketplace on claude.com, and its maker is credited as Lex from SigmaStudioz. The listing states the plugin's purpose in three parts: find the rule behind a family of results, predict the next case before building, and pick where the rule says success is possible. An "Add to Claude" link accompanies the listing.